The `action` field of the `org_security_control_attestation_updated` activity in the Claude Compliance API (`GET /v1/compliance/activities`) says what happened to a security control attestation. It has six possible values: `attested`, `changed`, `cleared`, `lapsed`, `renewed` and `unspecified`. With `attested`, an administrator recorded an attestation for a control that had none. With `cleared`, an administrator removed the attestation. The value `unspecified` is not used, so no activity is recorded with it.